Years ago someone scanned the lease for Ines's dental practice and saved it under a filename nobody remembers. She knows roughly what it says, and once she finds it she wants to check a date against the actual page.

The PaperOffice plugin for Claude, listed in the Claude marketplace, lets Claude find documents in a PaperOffice account by what they say, scans included. PaperOffice lists four ways of searching: full text, OCR (optical character recognition, which reads text from images), meaning and entities. Claude can also read a document's text and its extracted fields, and each value comes with its place in the original document.

Ines could ask, "Find our lease agreement and tell me the last day for notice," one of PaperOffice's own example requests, and use the value's place in the original to check it herself.